A travel comparison bot looks up fares online and then runs small scripts to rank them. While estimating costs, its developer adds a line for sandbox running time on every request and wonders whether it belongs there.

That depends on the web tool version. On the Claude API, the code execution tool is free when the request includes `web_search_20260209` or later, or `web_fetch_20260209` or later. Code execution calls in such a request add nothing beyond standard input and output token costs.

The free treatment covers code that Claude runs directly, such as the ranking scripts. It also covers dynamic filtering, where web results are filtered by code before reaching the context window. The developer should check each request's tool list. Requests with a qualifying web tool need no execution-time line, while requests without one fall under standard time-based code execution pricing.